An application security consultant distrusts automated fixes for one reason: he worries that a model copying a diff or a verdict from one place to another could alter a character or soften a doubt along the way. He asks whether the Claude Security plugin for Claude Code has that weakness.

The plugin's patch specification addresses it by dividing the work the same way its `report-spec.md` does: "the model narrates and decides, the script writes the files." The Security Lead agent records its decisions in a working record, `patches.json`. The script `patch_artifacts.py` then builds the deliverables from that record and from the raw diffs git wrote. The stated purpose is that "no diff byte and no confidence claim is ever re-typed by a model on its way to the user."